**Q: I'm deciding how tightly to lock down the machine that runs Claude Code's self-hosted Agent Proxy. Which secrets does it hold? I thought sessions had the CA key too.**

Sessions get only the certificate of the proxy's interception certificate authority (CA), never its key. The proxy has:

- The Agent Proxy key, which identifies the proxy to Anthropic.
- Any secrets you keep on its machine.
- The key of its interception CA, which lets it decrypt sessions' requests.

It also keeps the Anthropic tokens for runners and sessions in memory. And it sees the secret that a runner starts with: the environment secret or, for an on-demand runner, the single-use secret that its `spawn-runner` hook receives.